`GET /v1/organizations/me` is the Claude Admin API endpoint that returns information about your Anthropic organization. The Admin API manages the organization itself and does not send messages. In the Python SDK, the endpoint maps to a `retrieve()` method placed directly on the organization accessor, with no sub-resource in between:

```python
org = client.beta.organization.retrieve()
```

The `ant` command-line tool offers the same request:

```bash
ant beta:organization retrieve
```